**Will gap-surfacer automatically close a gap once it looks resolved?**

No. Closing gaps on its own is on the list of things that the gap-surfacer skill in Anthropic's regulatory-legal plugin does not do. Closing requires two things: a resolution note, and the human action that the note describes. If the note says a policy was updated and approved, a person has to have actually done that. You then close the gap with a command like this:

```
/regulatory-legal:gaps --close GAP-001
Resolution: "Policy updated v2.3, approved [date]"
```

The skill's role is to track gaps until they are closed and to notify the people responsible for closing them.